A cloud administrator moved her company's Office assistant to a new gateway address in the summer. After a later Windows update she restored a lawyer's older data, but his spring conversations don't show. He offers to sign out and point the add-in at the old address.

His diagnosis fits how Claude for M365 behaves in a third-party platform deployment without a Claude account sign-in. Restored conversations that were saved under a different connection, such as an earlier gateway URL, are listed only when that connection is used again.

The sign-out carries a cost, though. Signing out to change the connection deletes Outlook conversations, including restored ones. Before he does it, he should save any listed Outlook conversation that he needs with **⋮ > Download Transcript**, knowing that the file can't be loaded back into the add-in.